# Worked example: a small heat map in a Claude Code mod

**Goal:** show six status values as colored blocks, two rows of three, in a terminal pane of a Claude Code mod written in JavaScript.

**Element:** `Raster`, a grid of character cells that each carry a color. The terminal draws it, and heat maps are one of its uses, along with sparklines and game boards.

**Step 1: pack the cells.** A `Raster` expects its `cells` prop as one packed string, so the mod defines its own function to produce it. `cellsOf` is not an element. It is ordinary code in the mod that accepts rows of `[character, color]` pairs:

```javascript
const DEFAULT_COLOR = 0x01000000
function cellsOf(rows) {
  const numbers = rows.flat().flatMap(([char, color]) => [char.codePointAt(0), color, DEFAULT_COLOR])
  return new Uint8Array(Uint32Array.from(numbers).buffer).toBase64()
}
```

**Step 2: return the element.** Give it a `key`, the grid size in `columns` and `rows`, and the packed `cells`:

```javascript
Raster({
  key: 'grid',
  columns: 3,
  rows: 2,
  cells: cellsOf([
    [['█', 0x2e7d32], ['█', 0xf9a825], ['█', 0xc62828]],
    [['█', 0x2e7d32], ['█', 0x2e7d32], ['█', 0xf9a825]],
  ]),
})
```

**Result:** the pane shows green, amber, and red blocks on the first row, then green, green, and amber on the second.

**What changes on screen:** the drawn colors are approximations of the ones in the code, because a `Raster` rounds each color to a smaller palette. The green above is written as `0x2e7d32` and draws as `#337733`. A heat map built on this element can't count on exact shades reaching the screen.